A product lead has to choose among several language models for a patient-facing app. She wants to know which one her actual users would find helpful, and she needs a practical way to find out.

The founders of Juno, an AI health assistant for people living with chronic illness, faced the same choice and let users decide. They ran a head-to-head usability test with 100 people living with chronic illness. Each participant asked a real health question, such as describing a symptom and asking what to do. The participant then scored how useful each model's answer was. Claude Opus scored highest of the models the founders tried. The result covers those models and that group of 100 people, and the measure was usefulness as judged by the person who asked the question.